# Which authentication method suits WSL and SSH Code sessions on Claude Platform on AWS?

Claude Desktop on 3P can authenticate to Claude Platform on AWS in four ways: AWS sign-in (each person signs in through IAM Identity Center), an AWS profile (a named profile on each device), an API key in the configuration, or a helper script that prints the key. Where Code sessions run narrows the choice.

| Where the Code session runs | With AWS sign-in | With an AWS profile |
| - | - | - |
| Windows Subsystem for Linux (WSL) | Works in 20.10192.0 or later | Refused |
| macOS or Linux host over SSH | In 20.12914.0 or later, users sign in to AWS on each host | Same as AWS sign-in |
| Windows host over SSH | Use an API key or a helper script | Use an API key or a helper script |

**If developers work in WSL**, AWS sign-in has two conditions. Claude Desktop must be 20.10192.0 or later, because an earlier version can refuse to start these sessions. The WSL distribution must also mount the Windows drive, which is its default behavior. An organization on AWS profiles should move WSL users to an API key or a helper script.

**If developers connect to macOS or Linux hosts**, check the version. Before 20.12914.0, each host needs a launcher that supplies the credential for AWS sign-in or an AWS profile.

**If the SSH host runs Windows**, choose an API key or a helper script. Without a launcher, Claude Desktop passes that key to the host, so a helper script that prints a short-term key is preferable.